Someone who wants to manage streaming TV ads through Claude but has never used the Vibe platform starts by signing up, and the account is free. Registration takes place at vibe.co. The connection to Claude comes second and is made from the Claude marketplace page for Vibe.co, whose instruction reads: "New to Vibe? Create a free account at vibe.co, then connect it here."